An internal parts catalog at Tomasz's factory asks each visitor's computer to present a certificate. As the device administrator, he wants engineers to open that catalog inside Claude Desktop.

Claude Desktop v5.11492.0 (2026-11-12) added `builtinBrowserClientCertificateHosts` for third-party (3P) deployments, which use the organization's own model provider. The setting lists the sites that get a client certificate in the built-in browser and the preview panes, so Tomasz lists the catalog's site there. If the factory sat behind a proxy that asks for a certificate on every site, he would use `*` instead.

Only machine-wide device management can set this key, so engineers can't add it for themselves. Order matters in two cases: on Linux, or when it would be a Windows policy's only key, Tomasz adds it after the app has updated.